**From a feature idea to a PRD**

Turning a rough feature idea or problem statement into a structured product requirements document (PRD) means adding user stories, prioritized requirements, success metrics, and a managed scope. In Anthropic's Product Management plugin, the command for that job is `/write-spec`, which can also produce a feature spec. How a PRD is structured, how requirements are categorized, and how user stories and acceptance criteria are handled are the topics of the plugin's `feature-spec` skill.